**Q: My teammate says Linked billing requires holding an OAuth token for each customer on every billed call. True?**

That describes only one of the two options. In the Linked billing beta on the Claude API, the app's operator service account (the non-human account in your organization that is allowed to bill linked customers) can bill in either of these ways:

- **Its own credential:** the service account authenticates as itself and names the customer's user profile, so no customer token is involved in the call.
- **The customer's own OAuth access token:** a request made with that token counts as the operator service account, and the token can bill only the customer it belongs to.

Both routes lead back to the same operator account.